`iq_conversation:write` is a Zoom classic OAuth scope described as "Manage your conversations information". Its admin variant, `iq_conversation:write:admin`, is described as "Manage all conversations information". In the Zoom plugin's `classic-scopes.md` reference (anthropics/knowledge-work-plugins), the two scopes list an identical set of Zoom IQ APIs, in a different order. The wording of the descriptions differs, "your" conversations against "all" conversations, but neither scope has an associated API that the other lacks.